**Side by side: Claude Managed Agents sessions without and with async tools**

Async tools are a setting chosen when a Claude Managed Agents session is created, with `async_tools={"type": "enabled"}` in the Python SDK's `client.beta.sessions.create`. No session update changes the setting. They are a different feature from the Messages API's async tools. Four differences and similarities matter most to the author of a client.

*What the agent does during a call.* Without async tools, it does nothing else until its tool calls have results. With them, it keeps working. It writes scripts that call its tools, and Anthropic's servers execute those scripts. The client never receives an event that shows a script, only the usual events of each call that runs.

*What the status reveals.* With async tools the session stays `running` while anything else can continue. A call can therefore wait on the client without a `session.status_idle` event or a `session.status_idled` webhook ever appearing for it.

*When the client replies.* The arrival of a call's own event is the cue, not an idle. Replies are accepted while the session is `running`, and the client may answer a later call before an earlier one. Collecting several calls before answering is a mistake, because the server can hold a call back until others have answers, so the expected batch may not fill.

*When the client stops reading.* This rule is the same in both cases. The idle-break gate says to keep reading when the idle is `requires_action` and to stop at any other idle.

Async tools stay off on Amazon Bedrock, on a self-hosted Claude Managed Agents server and on models that don't support them.